**Review notes: an admin's draft memo about Claude on a nonprofit's Team plan**

An admin drafted a memo for the executive director. Four lines need changes.

> "Anthropic never uses anything we enter to improve Claude."

This overstates the position. By default, conversations (inputs and outputs), files and connected data from Team and Enterprise accounts aren't used to train Anthropic's models. The memo should add the exception: a thumbs-up or thumbs-down click sends that conversation to Anthropic as feedback, which may be used to improve Claude. Owners can turn the feedback setting on or off, so the memo should state the current setting.

> "Everyone on the account can read everyone's chats."

Incorrect. On Team and Enterprise, chats are private to each person by default. A colleague sees a conversation only when the person who had it shares it with them.

> "Any Owner can export all of our data."

The role is wrong. An organization has a single Primary Owner, usually whoever set up the account, and the organization-wide data export is what that role can do beyond an Owner's abilities. The export covers all conversations, so the memo should name who holds the role.

> "Writing the AI use policy will take me a week, and I'll approve it myself."

Both halves need correcting. Claude Academy's tutorial on nonprofit data handling and AI use policy estimates about 30 minutes of the admin's time on a Team plan. The longer wait is the few days that staff take to answer three questions. The signature at the end comes from whoever leads the organization, who in this case is the memo's reader.